The product team has just sent over its plans for the next releases, and the in-house counsel who supports them needs to turn those plans into a legal brief without starting from a blank page.

Anthropic's December 8, 2025 article about its legal team describes how product lawyer Mark Pike did this. He had earlier asked Claude to analyze ten of his recent memos, which became the basis of a skill, meaning a file of instructions that Claude loads when relevant. With that in place, he could upload a product roadmap into a Claude project, invoke the skill, and get a first draft in his own voice. The output is a first draft only. The same article warns that AI can still hallucinate and advises using it for first passes, triage and drafting rather than final judgment, with citations and outputs always verified.